**`mcp_tool_use` and `mcp_tool_result` come as a pair**

`mcp_tool_use` and `mcp_tool_result` are the two content blocks that a Messages API response contains when Claude uses a tool on a remote Model Context Protocol server through the beta MCP connector. The first describes the call and the second holds the output. The call's `id` reappears in the result as `tool_use_id`:

```json
[
  {
    "type": "mcp_tool_use",
    "id": "mcptoolu_014Q35RayjACSWkSj4X2yov1",
    "name": "echo",
    "server_name": "example-mcp",
    "input": { "param1": "value1", "param2": "value2" }
  },
  {
    "type": "mcp_tool_result",
    "tool_use_id": "mcptoolu_014Q35RayjACSWkSj4X2yov1",
    "is_error": false,
    "content": [{ "type": "text", "text": "Hello" }]
  }
]
```